**Worked example: one fund or two?**

Suppose an advisor runs the alts-brief skill from Anthropic's Claude for Financial Advisors plugin, CAIS returns positions, and the advisor also hands over an export from Addepar. The skill puts an export through the same rules as a platform read: the same-fund test, the as-of date comparison and the field-by-field order for choosing figures. Its numbers are labeled "per the Addepar export" rather than as a read, and Addepar's entry in the brief's Sources list still gives what Addepar's own read returned.

Claude must settle fund identity before merging anything, because a wrong merge puts one fund's figures under another's name. Consider three hypothetical pairs.

*Pair one.* The names differ only in case, spacing and punctuation, both say Fund V, and neither states a share class. These are the same fund and share one row. The rule settles it, so the advisor is not asked to confirm.

*Pair two.* The names would match, except that CAIS says Fund V and the export says Fund VI. The pair is unresolved, as it would be with Class A beside Class I or beside no class, with a legal suffix only one name carries, or with a bare identifier that no source ties to a name. It keeps two rows, and both count. The "For the advisor" part of the brief asks whether they are the same fund. Every affected total and flag names the pair and says what it would be if they are one fund, since silent double counting overstates the book. If their figures differ at one as-of date, the brief says that as one fund they would be a conflict, and the question also asks which figure is right.

*Pair three.* The names differ beyond such near-matches. They are different funds, and nothing is asked.